# Questions about per-group plugin policy in Claude Code

**A tester matches two Claude apps gateway policies. Which one applies?**
By default, the first policy that matches. Define one gateway policy per group, and order the list so that each person's own group policy comes before any other policy that would match them.

**Two gateway policies each register a marketplace. Does the user get both?**
No. A marketplace is a plugin catalog, and `extraKnownMarketplaces` is the map that registers it on a machine. The gateway doesn't combine the maps of different policies, so write out all the marketplaces a group needs in that group's policy.

**Do server-managed settings inherit from the organization-wide configuration?**
They don't. An Enterprise plan lets an administrator create a configuration for each group in the admin console, and it doesn't merge with the organization-wide one. A setting or marketplace that the group needs has to be repeated in it.

**Our marketplace has `relevance` signals, but one group never sees suggestions. Why?**
The `relevance` signals that a marketplace owner attaches to entries let Claude Code suggest a plugin when a project matches, but only under three conditions:

* The marketplace is registered on the user's machine.
* Managed settings list its name in `pluginSuggestionMarketplaces`.
* The same policy declares its source, through an `extraKnownMarketplaces` entry or an entry in the allowlist, `strictKnownMarketplaces`.

Check the settings that the group actually receives. A group's server-managed configuration that omits the name or the source won't pick them up from the organization-wide one. The official marketplace is the exception to the source rule, since it needs only its name listed.